Status messages that run too long, stop too short, or cover the wrong details for a product call for a prompt change when the agent runs on Claude Sonnet 5. Write out the form the messages should take and show samples that match it. An explicit description paired with examples is the recommended way to calibrate the user-facing progress updates that Claude Sonnet 5 gives across long agentic traces.